**The Cloudflare connector for Claude**

Cloudflare has a listing in the Claude marketplace on claude.com, and the listing states its purpose in one line: "Build websites and applications, and manage your Cloudflare account". The connector therefore has two jobs. One is building things on Cloudflare, and the other is administering the account in which those things live.

Its reach is the whole Cloudflare API, used from Claude. The listing describes the work as a sequence. A user first searches the API and the docs, and then acts on resources in their Cloudflare accounts. Four kinds of action are available: reading a resource, creating one, updating one and deleting one. The connector can therefore change an account as well as report on it.

Six kinds of resource are named: Workers, DNS, R2, D1, KV and Zero Trust. The listing ends that series with "and more", so those six are examples of what the connector can handle and not the complete set.

Two of the named resource types also receive special treatment through what the listing calls interactive apps. For Workers, an interactive app draws a diagram of the user's Worker. For D1, Cloudflare's name for the databases in question, an interactive app lets the user query their D1 databases. These apps come in addition to the general ability to read, create, update and delete Workers and D1 resources.